**An allow rule from a hook or SDK host that has no effect**

When an allow rule sent by a hook, an SDK host or a `--permission-prompt-tool` seems to be ignored in Claude Code, look at the rule's fields. A rule that lacks `ruleContent` and also contains unrecognized fields is passed over. This handling applies to allow rules delivered through `updatedPermissions`, and it arrived on January 5, 2027, in version 2.1.359.